Explanatory Output Style, a Claude marketplace plugin, presents its educational points in a distinctive insight box. The box opens with a "★ Insight" header followed by a horizontal line, holds 2-3 key points about the code, and ends with a second horizontal line. The example format looks like this:

```
★ Insight ─────────────────────────────────────
[2-3 key educational points about the code]
─────────────────────────────────────────────────
```